`{prompt}`, `{gold}` and `{grader_description}` are the three slots in the prompt template for a per-case LLM auditor, a model call that reviews one case of a Claude eval:

```
PROMPT:
{prompt}

REFERENCE ANSWER:
{gold}

GRADER BEHAVIOUR:
{grader_description}
```

The last slot describes how the grader decides pass or fail. The template instructs the auditor, "Be conservative - only flag when reasonably confident." It then requests a yes/no answer per issue, plus a one-line reason for each yes. Field names should be adapted to the eval's schema.